**What is monday, the thing listed in the Claude Marketplace?**

monday appears in the Claude Marketplace under the label "AI Workspace", marked "Powered by Claude". Its listing sums the product up in one line: "Plan, run, and deliver every team’s work, with AI and agents that drive business results." A little further on, the listing calls monday "the AI workspace for getting the big things done." Those descriptions are the listing's own claims about the product. The capabilities it names include ready-made or custom agents, a personal assistant called Sidekick, an app builder called monday vibe, a meeting tool called AI Notetaker, and AI workflows built from a simple description.